Session threads, a feature of the Claude Managed Agents beta, are the per-subagent event streams inside a multiagent session. Their REST endpoints all sit under `/v1/sessions/{session_id}/threads`. The ListThreads operation returns the threads belonging to one session, and its results are paginated:

```
GET /v1/sessions/{session_id}/threads
anthropic-beta: managed-agents-2026-04-01
```

In the Python and TypeScript SDKs the matching method is `client.beta.sessions.threads.list`, and in Go it is `client.Beta.Sessions.Threads.List`.